**Local MCP servers that stopped running in Claude Desktop v3.1623.0**

After the 2026-10-20 release of Claude Desktop (v3.1623.0), several kinds of local MCP server could be stopped by managed configuration: servers from plugins (an organization's marketplaces counted, the org-plugins directory did not), servers in Claude Code's `managed-mcp.json` that use `${VAR}`, and, in Code, servers from Claude Code's own configuration files. The setting responsible was `isLocalDevMcpEnabled` with the value `false`. The `${VAR}` rule was narrowed in v3.1623.4 (2026-10-22), which exempted variables used only in `env` values.